# A multi-file custom skill: the Financial Modeling Suite

A custom skill is a package of specialized expertise that an organization writes to teach Claude its own workflows and domain knowledge, as distinct from Anthropic's pre-built skills for Excel, PowerPoint and PDF. The Claude Cookbook notebook "Building custom Skills for Claude" (published October 15, 2025, written in Python) presents three examples, and the Financial Modeling Suite is the most advanced of them. It shows that a skill can span several files and carry complex calculations, in this case for valuation and risk analysis.

The suite offers four capabilities:

- **DCF valuation** builds complete discounted cash flow models.
- **Sensitivity analysis** tests how changes in variables affect a valuation.
- **Monte Carlo simulation** models risk with probability distributions.
- **Scenario planning** works through best, base and worst cases.

All of its files sit in `custom_skills/creating-financial-models`. Two of them are Python modules: `dcf_model.py` holds the DCF valuation model, and `sensitivity_analysis.py` holds the sensitivity analysis framework.

The whole folder is uploaded at once through `create_skill`, a helper that belongs to the notebook. Here `client` is an `Anthropic` client from the Python SDK:

```python
SKILLS_DIR = Path.cwd().parent / "custom_skills"
modeling_skill_path = SKILLS_DIR / "creating-financial-models"

result = create_skill(client, str(modeling_skill_path), "Financial Modeling Suite")
if result["success"]:
    modeling_skill_id = result["skill_id"]
    print(f"Version: {result['latest_version_id']}")
else:
    print(f"Upload failed: {result['error']}")
```

A successful result supplies `skill_id` and `latest_version_id`, while a failed one supplies `error`. The `skill_id` is worth keeping in a variable, because later message requests identify the skill by that value.